A multipart upload left unfinished is stopped after 7 days, stray delete markers get removed, and old object versions under `slab/` and `media/` are deleted after 3 days. Lifecycle rules do that housekeeping. Two other protections, a ban on permanently deleting versions under `slab/` and the rejection of any request lacking TLS, come from the bucket policy. Both sets are created by the setup file for customer-owned storage on Amazon S3 in the Enterprise Frontier Safeguards beta.